A game studio's programmers work almost entirely in Claude Code sessions, and nobody has labeled any claude.ai project. The tools developer wants spending per game title and wonders whether he must first create and tag projects just to get a report.

He doesn't. A Usage and Cost Analytics API report with chat and session tags, which are labels on chats and on Claude Code and Cowork sessions outside projects, treats tagged projects as optional. It shares the prerequisites of a report by project tag: access, a tag key such as `cost_code`, and an Analytics API key. The studio also needs a tag that members can add to sessions, which an owner enables on the claude.ai tags page by setting **Chats and sessions** to **Optional** or **Required**. Access matters because these reports are in beta for eligible Claude Enterprise organizations.